Tomás was given a custom role in his university department's Claude Enterprise organization. He can see the option for keeping Claude's processing in the United States, but he cannot flip it, and he assumes the page has a bug.

His role explains the behavior. The option is US-only inference, a setting on usage-based Enterprise plans that keeps inference (the model processing behind Claude's responses) on US servers. Three groups can change it: Primary Owners, Owners, and members holding a custom role whose Privacy permission is set to "Can manage". A member whose Privacy permission is "Can view" sees the setting but has no way to change it, which matches what Tomás is experiencing. He can ask a Primary Owner, an Owner, or a colleague with Privacy set to "Can manage" to make the change.